**What do the retention numbers look like for Notability Learn users compared with everyone else?**

Notability reported figures for an April 2026 cohort. Among users of Notability Learn, the note-taking app's AI study layer built on Claude, 85% returned the following week, against a 58% baseline. At week eight, 57% of Learn users were still active, versus 37% across all Notability users. Matt Todd, Senior Engineer at Notability, offered a caution that applies to this comparison: "Students who reach for Learn are already more motivated than the average note-opener."